**What's the difference between `No audio detected from microphone` and `No speech detected` in Claude Code dictation? They sound identical to me.**

They point to different stages. `No audio detected from microphone` means the recording began but picked up silence. Make sure the right input device is the system default and that its input level isn't muted or close to zero. On Windows, open Settings → System → Sound → Input and select your microphone. On macOS, look under System Settings → Sound → Input.

`No speech detected` means audio did arrive at the transcription service, but it recognized no words. Move closer to the microphone, cut background noise, and check that your dictation language (Claude Code's `language` setting) is the language you're speaking.